Claude for Microsoft 365 brings Claude into four Microsoft applications as sidebars: Excel, PowerPoint, Word and Outlook. It is best for two things, editing in place and carrying context across documents. The individual sidebars are named Claude for Excel, Claude for PowerPoint, Claude for Word and Claude for Outlook, each one running inside the application it is named after.